Is that option plain text, JSON, or a list? A developer scripting a hotel concierge prototype keeps guessing, and has been wrapping everything in JSON brackets. Flags in `ant`, the CLI for the Claude API, come in three kinds.

Scalar fields map directly, as in `--name "Research Agent"`. Structured fields accept strict JSON or relaxed YAML with unquoted keys, as in `--model '{id: claude-opus-5-6}'` on `ant beta:agents create`. Repeatable flags (`--tool`, `--event`, `--message`) build an array, adding one element per use.

A three-turn conversation is therefore three `--message` flags, each holding a structured value:

```sh
ant messages create --model claude-opus-5-6 --max-tokens 1024 \
  --message '{role: user, content: "Is the pool heated?"}' \
  --message '{role: assistant, content: "Which hotel are you staying at?"}' \
  --message '{role: user, content: "The Harbor Inn."}'
```

Appending `--help` to any subcommand lists its flags.